**How do I check how much a Managed Agents session has spent against its cap?**

Read the session object. In Claude Managed Agents (beta), it holds the session's `budget` along with a `usage` object. There, `usage.list_cost` is the consumed list cost, meaning spend priced at public list rates. `usage.active_seconds` is the running time on which runtime cost is priced, and when concurrent threads are active at the same moment, the overlap is counted once.

A session paused with the stop reason `budget_reached` will show `usage.list_cost` equal to or a fraction above `max_list_cost`, the cap in its budget. That overshoot is expected: the request that pushed the total over the cap finished before the session paused.